**Planning note: what you build and what Claude Managed Agents supplies**

A team estimating an autonomous agent project can sort its backlog by asking who provides each piece under Claude Managed Agents, which is in beta.

**Tickets to close.** The agent loop, the sandbox, the tool execution layer and the runtime come with the service. Managed Agents provides the harness and infrastructure, giving Claude a fully managed place to read files, run commands, browse the web and run code securely. The harness also has prompt caching, compaction and further performance optimizations built in, intended to keep agent outputs efficient and high in quality. Recurring runs are covered by scheduled deployments, which run an agent on a cron schedule.

**Tickets to keep.** The remaining work follows the four core concepts of agent, environment, session and events:

1. Create an agent, the definition of model, system prompt, tools, MCP servers and skills.
2. Create an environment, which sets where the agent runs.
3. Start a session, a running instance of the agent.
4. Send events, the messages between your application and the agent, and stream the responses.
5. Steer or interrupt the agent when needed.

**Tickets that depend on hosting.** Two options put parts of the system on your own infrastructure. A self-hosted sandbox moves execution onto infrastructure you control, which serves compliance or data-residency requirements. Self-hosted Claude Managed Agents moves the whole service there. A team that picks the Anthropic-managed cloud sandbox takes on neither.